**Tool output versus code checks on Claude Platform**

Tool output cannot get past the checks that an application enforces in its own code, such as an approval lookup or a list of allowed values. It can still change which approved step or listed value Claude uses, and when Claude uses it. Three practices for async tools lower that risk without removing it: treating all tool output as untrusted, stating where third-party text came from, and escaping the angle brackets in that text.